Proxy settings and chart values are what an administrator works with to control how a Claude Enterprise MCP tunnel runs. Someone preparing OAuth sign-in for an MCP server behind the tunnel needs permission to edit that setup, since an editable tunnel with a route to the MCP server is a prerequisite. Such a tunnel is deployed with either Helm or Docker Compose. Both kinds of setting fall under the tunnel's configuration, and the reference topic that describes them is named Configuration.